**Duplicate `Anthropic-Allowed-Tenant-Ids` headers**

`Anthropic-Allowed-Tenant-Ids`, the tenant allowlist header that a network appliance injects into Claude for Government traffic, may appear only once per request. When a request carries more than one copy, Claude for Government rejects it with HTTP 400 and the error code `tenant_restriction_header_invalid`. To allow several tenants, put their IDs in a single header, separated by commas:

```text
Anthropic-Allowed-Tenant-Ids: umb_00000000-0000-4000-8000-000000000000, umb_11111111-1111-4111-8111-111111111111
```